**Q: I'm fairly new to vision work. Our app sends chart photos to Claude Opus 4.6 and converts the coordinates it gets back to fit the original picture. Anything image-related to watch when we adopt Claude Fable 5.2?**

Two items apply to any image-sending app that comes from Claude Opus 4.6 or earlier.

The first is budget. Images have a higher resolution and a higher token cost on Claude Fable 5.2, so the per-image token figures that you used on Claude Opus 4.6 need to be replanned.

The second is your conversion step. Code that rescales coordinates, such as the function that maps positions onto your original chart photo, has to be updated for the new model.

Recount your text prompts during the same pass, because identical text can take more tokens on Claude Fable 5.2.